Relocating the call is the standard remedy for Claude API sandbox-restriction errors in Claude Managed Agents (beta, header `managed-agents-2026-04-01`). These are the 400 and 403 errors that the API returns for certain requests made by code in a cloud sandbox with `limited` networking. Once the message is identified as one of them, the request should be moved so that it is sent from outside the sandbox. Extra entries in `allowed_hosts` change nothing, since the Claude API produces the error. Do not enable `unrestricted` networking either, because it lets anything in the sandbox leave.